Take an Enterprise Admin API key that was created with only the `read:members` scope. It can look up a Claude Enterprise member by email, but signing that member out through the beta endpoint `POST /v1/organizations/users/{user_id}/sign_out` needs `write:members`, so the attempt fails with 403. A different status covers a request with no key, an invalid key, a deleted key, or a parent-organization key that isn't bound to a single organization. Each of those four situations produces 401.